**How can I see which encryption keys and buckets a Google Cloud project uses for Claude?**

Call the "Get Google-Managed Project Data Controls" endpoint, which belongs to the beta Organization API within the Claude API. It is a GET request, and the `{project_number}` segment of the path identifies the Google Cloud project that you want to inspect:

```
GET /v1/organizations/providers/google/projects/{project_number}/data_controls
```

The response gives that project's encryption keys and storage buckets for Claude on Google Cloud's Agent Platform. It also reports the status of each region. To change these settings, the Organization API has a separate operation, "Update Google-Managed Project Data Controls", which uses POST on the same path.